A Claude Enterprise admin who wants members' starting model to keep up with new releases without manual edits should select "Use Anthropic's recommended default." One who wants a particular model selects "Choose a specific model" instead, and can pick only from models that are enabled in the Model access area of the same page. Both options appear in the model dropdown under Default model at Organization settings > Models, and the admin finishes with "Save changes."